# Questions and answers on groups, roles and service accounts in the Claude Platform Organization API

**How is an RBAC Group created?**
RBAC stands for role-based access control. `POST /v1/organizations/rbac_groups` creates a group in the Claude Enterprise tenant, and a group made this way has source type `"direct"`.

**How can existing groups be found?**
`GET /v1/organizations/rbac_groups` lists the groups in the tenant. To retrieve one by ID, use `GET /v1/organizations/rbac_groups/{rbac_group_id}`.

**How are people added to or taken out of a group?**
Three calls handle membership, listing, adding and removing in that order:

```
GET /v1/organizations/rbac_groups/{rbac_group_id}/members
POST /v1/organizations/rbac_groups/{rbac_group_id}/members
DELETE /v1/organizations/rbac_groups/{rbac_group_id}/members/{user_id}
```

**Does that work for every group?**
No. If an identity provider provisioned the group, giving it source type `"scim"`, the API cannot modify its membership.

**Where can the permissions of an RBAC Role be seen?**
They are listed by `GET /v1/organizations/rbac_roles/{rbac_role_id}/permissions`. The organization's roles are listed at `GET /v1/organizations/rbac_roles`, and a single role is retrieved at `GET /v1/organizations/rbac_roles/{rbac_role_id}`.

**How is a service account's workspace membership deleted?**
Send `DELETE /v1/organizations/workspaces/{workspace_id}/service_accounts/{service_account_id}`, the operation called Delete Service Account Workspace Member.

**Will an Admin API key authorize that deletion?**
It will not. The operation requires an OAuth access token carrying the `org:admin` scope. Such a token is obtained either by running `ant auth login --scope org:admin` or through a workload identity federation rule.